The Sales plugin for Claude Cowork supports prospecting, crafting outreach, building deal strategy, preparing for calls, managing a pipeline and writing personalized messaging. Building a one-page account brief does not depend on it. Where an admin manages plugins and has not yet made the Sales plugin available, the user can skip installing it and give Claude a plain prompt that describes the brief.